**The Data retention page and AWS KMS keys on Claude Platform on AWS**

The Data retention page of the Claude Console (`platform.claude.com/data-controls/retention`) is where Claude Platform on AWS users register and attach AWS KMS keys. A dropdown menu at the top of the page controls which task is at hand. With **Organization** selected, the **Encryption keys** section is shown, and the Admin role can register keys in it. With a workspace selected, you attach a registered key by choosing it under **Encryption key**.